Only one department at a landscaping firm is piloting message screening for Claude Enterprise, limited by role and to a small share of traffic. Now the developer wants attachments examined too, and she has started provisioning a second URL, a second secret and a separate pilot configuration.

None of that is needed for file checks, the beta feature that sends details of covered claude.ai uploads to the organization's AI security server. File checks go to the same endpoint as prompt checks, use the same signing secret, and follow the same **Failure handling** setting when the server doesn't answer. Shadow mode, the rollout percentage and **Limit by role** apply to file checks as well.

Her existing server therefore has to handle the new requests, called file frames, and the pilot's role limit and percentage carry over once **Check files** is on.